**If I refresh a Claude sign-in with fewer scopes, do I lose the others permanently?**

No. Signing in with Claude (beta) lets a refresh request carry a narrower `scope`, and you can go back to the wider set afterward. Omit `scope` from a later refresh and you get all scopes the person approved that remain turned on for your app, even if the previous refresh was narrowed.

Suppose the person approved `openid`, `email`, `profile` and `offline_access`. One refresh can ask for a subset, and the next can leave `scope` out to cover all four again, as long as each is still on. Whatever you send must be limited to scopes the person approved. Keep `openid` among the refresh's scopes if you want an ID token back.